The grader of an outcome in Claude Managed Agents (beta) scores each iteration of the agent's work against your rubric. An outcome is a goal set with a `user.define_outcome` event, and the rubric is its list of criteria. The grader is not the agent reviewing itself: it is separate and has an independent context window. After scoring, it feeds the gaps back to the agent one criterion at a time, which gives the agent the material for its next revision.